**Hunting for repeated calls across a brewery's codebase**

Over two years, a craft brewery's developers wrote several small helpers that ask Claude a question, run whatever tool it requests, append the result and ask again. Some are in Go, one is in PHP, and another is a shell script. The lead developer wants to find them all and stop maintaining the repetition.

Claude Managed Agents, a beta feature, is managed infrastructure that replaces a hand-written agent loop, and it removes most of this code. The loops to look for are wrapped around the Messages API call, spelled differently in each place:

| Language or tool | Call |
| --- | --- |
| Go | `client.Messages.New()` |
| PHP | `$client->messages->create()` |
| CLI | `ant messages create` |
| Python | `client.messages.create()` |
| C# | `client.Messages.Create()` |
| Java, Rust | `client.messages().create()` |
| HTTP | `POST /v1/messages` |

On Amazon Bedrock, parts of the general migration steps don't apply as written.